**The `parameters` object in the Snowflake SQL API v2**

`parameters` carries session parameters in a statement request, with every value passed as a string. The snowflake-api skill reference in Anthropic's claude-tag-plugins repository lists these among the commonly useful ones:

- `QUERY_TAG` (default `""`) is free text for auditing, visible as `QUERY_HISTORY.QUERY_TAG`.
- `TIMEZONE` (account default) is the session timezone for `TIMESTAMP_LTZ` and `CURRENT_TIMESTAMP`.
- `STATEMENT_TIMEOUT_IN_SECONDS` (account default) is a server-side hard cap on statement runtime.
- `BINARY_OUTPUT_FORMAT` (default `HEX`) selects `HEX` or `BASE64` for binary columns.

```json
"parameters": { "TIMEZONE": "UTC", "QUERY_TAG": "sql-api" }
```